**Getting project context to Claude automatically in Claude Tag**

To have Claude know a project's instructions without pasting them into a thread, keep them in the GitHub repository itself. Once Claude Tag finishes cloning a granted repository, the next turn brings in `CLAUDE.md`, `.claude/CLAUDE.md`, and the files matching `.claude/rules/*.md` as project context. On that same turn, any skills stored under `.claude/skills/` become usable in the session. The timing matters: the material arrives after the clone completes, on the following turn, with no extra request. These files together are the repository's Claude Code configuration.